**I recall Maine banning AI therapy outright and Tennessee giving AI legal personhood. Do I have those right?**

Neither matches what the AI Governance Currency Watch records. That file, part of the AI Governance plugin in Anthropic's anthropics/claude-for-legal repository, gives both laws' status as of May 2026. Maine's LD 2082, signed on April 13, 2026, prohibits AI-delivered therapy without a licensed professional, so the prohibition turns on the absence of that professional. Tennessee's SB 837 goes the opposite way from personhood: it provides that "person" in the Tennessee Code does not include AI. The file directs readers to the Maine Legislature and the Tennessee Legislature respectively to verify each entry.